**Q:** Why can't I just write `Agent: agent.ID` in `BetaSessionNewParams`? The Go compiler complains about the type when I start a Claude Managed Agents session.

**A:** The `Agent` field in the Anthropic Go SDK is a union, `anthropic.BetaSessionNewParamsAgentUnion`, rather than a plain string. To reference an agent by its ID, set the union's `OfString` variant and wrap the ID with `anthropic.String`:

```go
session, err := client.Beta.Sessions.New(ctx, anthropic.BetaSessionNewParams{
    Agent: anthropic.BetaSessionNewParamsAgentUnion{
        OfString: anthropic.String(agent.ID),
    },
    // other session fields
})
```

The ID must belong to an agent that already exists, such as the one `client.Beta.Agents.New` returned during setup. When you need a specific agent version, switch to the typed `OfBetaManagedAgentsAgent` variant (named `OfBetaManagedAgentsAgents` in Go SDK 2.16.0 and earlier).